**My helper builds Claude Managed Agents SDK calls by appending `.create` to each resource path. It works for agents and vaults but falls over on session resources. What's the right verb?**

The verb is `add`. Session resources, the `resources` collection nested under sessions, don't use `create`. The beta methods in Python and TypeScript, under `client.beta`, are:

```
sessions.resources.add
sessions.resources.retrieve
sessions.resources.update
sessions.resources.list
sessions.resources.delete
```

Go follows the same choice, with `Sessions.Resources.Add`, `Get`, `Update`, `List` and `Delete` under `client.Beta`, so the first method there is `Add` rather than `New`. If your helper also appends `.archive`, skip it for this resource, because session resources are delete-only.